A Bedrock agent that runs on Claude Sonnet 5.5 with the beta browser and computer use SDK toolsets cannot count on moving to Claude Sonnet 5.6 in place, because Amazon Bedrock's list for these Python and TypeScript classes omits that version. Going from Opus 5.5 to Claude Opus 5.6, or from Fable 5.1 to Claude Fable 5.2, meets the same gap. The AWS offering that does list those three models, through the Messages API, is Claude Platform on AWS.